# When your organization restricts which API providers Claude Code may use

Through managed settings, an organization can narrow the API providers open to Claude Code, down to none. A narrowed set is announced with `Your organization's managed settings allow Claude Code to use: <providers>`. An empty set produces `Your organization's managed settings allow Claude Code to use no API provider at all`. It is also possible to end up with no usable sign-in, and the setting behind that outcome is `allowedProviders`, which appears by name in `Your organization's managed settings (allowedProviders) leave no sign-in you can use here`.